A sourcing specialist walked into her last negotiation quoting list price, and the vendor knew her company's real spend better than she did. The contract was in a shared drive, the spend was in the card system, and the complaints from users were scattered through a chat channel.

Three connectors in Claude Cowork, set up under Customize → Connectors, bring those pieces together for negotiation prep. Google Drive pulls the signed agreement, the renewal PDF and the comparable quotes from the procurement folder. Brex pulls current spend with the vendor, so the negotiation opens with the real number rather than list price. Slack is optional: it pulls stakeholder asks and pain points from the vendor channel, so the brief covers what the business actually wants. If she has no such channel, she can connect the first two and leave Slack out.